"Loop engineering: Getting started with loops," a Claude Code article from June 30, 2026, lists clear success and stop criteria among its ways to keep token usage bounded. In the Claude Code team's definition, a loop is an agent repeating cycles of work until a stop condition is met. The article recommends being specific about what done looks like, so that Claude can arrive at the solution sooner, with the caveat "but not too soon."